`approval_state` is a required enum in the NCR (nonconformance report) contract of the claude-for-manufacturing plugin, governed by rule 8 of the rules shared by all the plugin's handoff contracts. Its values are `draft`, `approved` and `rejected`. Two related fields can be null: `approved_by`, a string, and `approved_at`, a timestamp with zone. Both are required before the NCR can proceed down the chain.